**`docs_file_uploads:write`, `docs_import:write` and `docs_import:read`**

These three classic Zoom OAuth scopes relate to importing into Zoom Docs, and each also exists with an `:admin` suffix. `docs_file_uploads:write` is tied to the API "Create file upload for docs import or attachments". `docs_import:write` is tied to "Create a new file by import". `docs_import:read`, described as "Get import task status", is tied to "Get file import status". The Zoom plugin's classic scopes reference in `anthropics/knowledge-work-plugins` shows the same API for the plain and `:admin` version of each.